**First day with the Anthropic Python SDK, and my account is on Claude Platform on AWS. Which class do I import?**

Import `AnthropicAWS`. Install the SDK with its AWS extra first:

```
pip install -U "anthropic[aws]"
```

Then build the client and send a message:

```python
from anthropic import AnthropicAWS

client = AnthropicAWS()
client.messages.create(
    model="claude-opus-5-6",
    max_tokens=1024,
    messages=[{"role": "user", "content": "Hello"}],
)
```

Called with no arguments, `AnthropicAWS()` reads the AWS region from `AWS_REGION` and the workspace ID, which routes requests to your Claude workspace, from `ANTHROPIC_AWS_WORKSPACE_ID`. Neither value has a default, so set both before running the script. The model ID is the plain first-party string, without a provider prefix.